**Q: Am I right that the Google Sheets workbook from the corporate-legal tabular-review skill has four tabs, not just the review grid?**

Yes, four is correct. The tabular-review skill in Anthropic's claude-for-legal repository defines these sheets for its Google Sheets workbook:

- `Review` is the main grid.
- `Flags` has one row per flagged cell.
- `_schema` holds the column definitions, taken from `.review-schema.yaml`.
- `_summary` holds counts, the flagged columns and a verification reminder.

This structure mirrors the skill's Excel spec exactly, with the same sheets and the same semantics, built using Sheets-native mechanics. The Google Sheets spec also says the `_schema` and `_summary` sheets must always be written.